**Tier 2 versus Tier 4 in the integration-management skill's contract list: what's the difference?**

Within the corporate-legal plugin of Anthropic's claude-for-legal repository, the integration-management skill sorts an acquired company's contracts into tiers during `--contracts` mode. Tier 2 is labelled "Material, consent required." It holds contracts where an assignment restriction is present but which are not named in the purchase agreement's Required Consents schedule. The recommended timeline for Tier 2 is to obtain consent within Day 90, one of the skill's Day 1/30/90/180 workplan phases.

Tier 4 is "Auto-assign / no action." Those contracts assign automatically or under an affiliate or successor provision. They are tracked only, and no outreach to the counterparty is needed.